**Deciding centrally which tool servers staff may connect**

Adaeze administers developer tools at a logistics company. Engineers keep connecting Claude Code to outside tool servers, and her only control is a wiki page listing the approved ones, which few people read.

Those servers use MCP, an open standard, and Claude Code has a control for them. Version 2.0.22 (October 17, 2025) added support for an enterprise-managed MCP allowlist and denylist. The allowlist names what is permitted and the denylist names what is blocked. Because the enterprise manages both lists, they fit Adaeze's goal better than a page of advice does.

Her engineers who work inside an editor gained something from the same release. Claude Code 2.0.22 also added an IDE toggle to enable or disable thinking.